After working through token rates, cache pricing and payment options, a team lead may still have a question about what the Claude API will cost. Anthropic takes such follow-up pricing questions by email. The lead can describe the question in a message and send it to Anthropic's support address, which is support@anthropic.com.